A security report's account of its own rigor can be checked when it is calculated by code instead of being stated by the model that found the issues. The same report can also stop findings from overstating themselves, by holding confidence to what verification earned and by limiting severity to what the confirming verifiers support once two of them have rated it. These rules govern the reports written by the Claude Security plugin for Claude Code, where verifiers are independent agents assigned to disprove each candidate finding.